# Glossary: five terms for carrying Claude Haiku 5.5 reasoning between requests

These entries apply to Messages API code that sends thinking blocks back to Claude Haiku 5.5 (`claude-haiku-5-5`) in later requests.

**Thinking block.** A content block of type `thinking` that carries the model's reasoning. On Claude Haiku 5.5, its `thinking` field is empty by default and only a `signature` is present. Whether a later request can use the block depends on the account, the preceding content and the receiving model.

**Producing account.** The account whose request generated the block. A Claude Haiku 5.5 block works there and in accounts linked to it. Sent from anywhere else, the block is removed by the API before it reaches the model, and the request completes without that reasoning.

**Append-only conversation.** A conversation that grows only at the end. Claude Haiku 5.5 conversations should be kept this way, because a block remains valid only while the `system` prompt, the `tools` and all earlier messages stay as they were.

**Prefix check.** The check that a thinking block fails once the content before it has changed. A failure might return a 400 error, or it might not, so client code needs a plan for either outcome.

**Silent drop.** Removal of a block with no error response. Two situations cause it for Claude Haiku 5.5 blocks: an account that is neither the producer nor linked to it sends them, or the request is addressed to Claude Haiku 4.5, which can't read them. The opposite direction is safe: when a conversation moves from Claude Haiku 4.5 to Claude Haiku 5.5, its reasoning is kept.